An administrator at a furniture marketplace remembers trying to change a control's value on Tuesday and getting a message about a comment. She now searches the Activity Feed for her attempt and finds nothing, which makes her wonder whether the change half went through.

Nothing was changed. When the Security posture page in claude.ai refuses a save because of a comment, the attestation stays as it was, and the Activity Feed records no activity for the refused save. This holds for both comment-related messages: the one about a comment that the page no longer shows for the organization, and the one about a comment that couldn't be loaded.

The empty feed is therefore the expected result. To make progress, she contacts the Anthropic account team for the first message, or reloads the page and tries again for the second.